A nurse practitioner learns during an appointment that her patient skips meals near the end of each month. She can send him to a food bank, but she would like to know whether he ever went. FreshTrak Health, Mid-Ohio Food Collective's platform behind the Mid-Ohio Farmacy program, is built around that loop. According to Anthropic's case study, providers at partner health systems screen patients for food insecurity and refer them to the Food Collective, with a link to the electronic health record. With Claude, the Food Collective's team built the integration that does four things in sequence. It carries the referral into FreshTrak, enrolls the patient, records every Farmacy visit, and sends the outcome back to the care team. That last step is how the referring clinic learns what came of the referral.